**What reaches `pivot.claude.ai` when an admin grants Graph consent**

Two values arrive at `pivot.claude.ai/auth/callback` when an administrator grants Microsoft Graph consent for Claude's Office add-ins: `admin_consent`, a boolean holding the result, and `tenant`, the tenant's ID. No access token and no authorization code travel with them, and all the administrator sees on the page is a confirmation message. The redirect is limited to those values by Microsoft's specification for its admin-consent endpoint, which is the endpoint behind the add-ins' Graph consent link.